An export of local session transcripts from the Claude Compliance API can carry on when one session proves unreadable even oldest first. Hold on to the pages retrieved so far, mark that session incomplete, and move to the remaining work without resending the failed request. Give your Anthropic representative the `request-id` header from the response. These steps apply when an oldest-first call to `GET /v1/compliance/apps/sessions/local/{session_id}/messages` returns the 400 error code `transcript_page_read_limit_exceeded`.